A product manager at an engineering consultancy wants lessons-learned reports that show "everything Claude saw and thought" during a cloud session, screenshots included. The developer has to say how much of that request can be built.

The available material is the remote session transcript from the Compliance API, which Claude Enterprise organizations fetch from `/v1/compliance/apps/sessions/remote/{session_id}/messages`. It holds four kinds of content: user prompts, assistant responses, tool calls and tool results. Thinking blocks are not included, and neither are images, so the report can't show Claude's thinking or the screenshots.

Two further limits affect the labels. The transcript doesn't contain every message that Claude received, so the report shouldn't present it as Claude's complete input. A message with the `user` role is also not always from a person, which makes "human said" an unsafe caption to apply automatically.